Edit permission in `/claude-api latency-optimize`, the claude-api skill's latency workflow for Claude API projects, follows from the request:

- A request for changes ("make it faster", an idea to try, "find what you can") allows uncommitted edits to the working tree with no further prompt.
- A bare subcommand, a question, a request for links or "change nothing" allows no edit; the diff is described and offered.

Neither kind of request approves spending or committing. Each of those needs a yes of its own.